A university systems administrator named Priya has fetched the first batch of her Claude Enterprise tenant's access groups and now wants the second batch. Her first instinct is to send a number, such as 2, the way she would on a numbered results list.

The Claude API's List RBAC Groups endpoint (`GET /v1/organizations/rbac_groups`, a beta organization endpoint limited to Claude Enterprise organizations) pages with a token instead. Its optional `page` query parameter is a string, and the value to give it is the `next_page` token from the previous response. Her first request omits `page`. If that response carries `"next_page": "eyJjdXJzb3IiOiAicmJhY19ncm91cF8wMSJ9"`, the next request is:

```bash
curl "https://api.anthropic.com/v1/organizations/rbac_groups?page=eyJjdXJzb3IiOiAicmJhY19ncm91cF8wMSJ9" \
    -H 'anthropic-version: 2026-10-21' \
    -H "Authorization: Bearer $ANTHROPIC_API_KEY"
```

Each later request reuses the token returned by the one just before it.